# How to move an `ant` CLI profile to another workspace

A token from an interactive sign-in with the `ant` CLI (the Claude Platform command-line tool) is scoped to one workspace at most, and the CLI sees only the resources that belong to that workspace. A profile is the named record under which the CLI stores a sign-in, along with its organization and workspace. These steps point an existing profile, `other-ws`, at a different workspace.

**1. Look at the profile first.** Name it with the `--profile` flag on `ant profile get`:

```bash
ant profile get --profile other-ws
```

**2. Record the new workspace.** Give `ant profile set` the key `workspace_id`, the ID of the target workspace and the profile name:

```bash
ant profile set workspace_id wrkspc_01... --profile other-ws
```

**3. Sign in again under the same profile.** This step mints a token for the new workspace:

```bash
ant auth login --profile other-ws
```

On a remote host with no browser, add `--no-browser` to print the authorize URL, then paste the returned code into the terminal.

**4. Confirm the result.** The `(active)` rows of `ant auth status` show which credential source and workspace the CLI selected:

```bash
ant auth status
```

Step 3 has one side effect. A sign-in that names a profile with `--profile` makes that profile active, so later commands that name no profile use `other-ws`. To return to your everyday profile, run `ant profile activate default`.